A K-12 teacher who needs a brand-new math, ELA, science or social studies lesson usually needs more than an outline. One package covers a standards-aligned plan that is ready to teach, student-facing materials, and a teacher observation template. Producing that package from scratch is the job of the `k12-lesson-plan-creation` skill, which Anthropic publishes on GitHub in the repository anthropics/k12-teacher-skills.